**Comparing allowed addresses against a network inventory**

An administrator who keeps a record of company network addresses may want a job that checks it against what Claude Platform allows and swaps in a new list when they differ. Starting December 9, 2026, such a job could read and replace the list for either a Claude Enterprise (claude.ai) organization or a Claude Console organization. The capability was released in beta, as IP allowlist management in the Admin API.